**Q: I own an MCP gateway that trusts agent tokens from another team's self-hosted Claude Managed Agents servers. They told me their signing key leaked and they've already published a new one. Is there anything left for me to do?**

Three things, and the first is urgent. Your gateway keeps accepting tokens signed with the leaked key until it gets the new key set, so their publishing it doesn't protect you by itself. Fetch the new set now, or paste it in. Next, confirm that every instance of your gateway has dropped the leaked key. After that, revoke each session or credential that was issued for that team's tokens.